The headline number of an eval-driven Claude cost-reduction search comes from the final joint confirm, Step 5 of the search order, which tests the full (model, prompt, effort) configuration at n>=3, on held-out cases if any exist. It reports against the same three adoption gates used for individual changes: quality band, cost margin and mechanism. Per-round selection scores are not the headline, because three sequential selections, each made on the data that chose it, overstate the combined win.